**A claim to leave alone**

Tomás, an identity engineer, is connecting his company's build cache to Claude Code sessions. He would like each request to carry a statement from the company's login provider vouching for the user, and he has drafted a rule that rejects any token without one.

That rule would block legitimate traffic. In a Claude Code self-hosted environment (public beta on Team and Enterprise plans), the session token is the JWT in `CLAUDE_CODE_SESSION_ACCESS_TOKEN`. Its `act.attested_by` claim is reserved for the upstream identity provider's attestation for the creating user. Services should expect the claim to be absent and should not depend on it.

Tomás deletes the rule. His cache verifies the token and keys identity on `act.sub`, the creator's `user:<id>` or `agent:<id>` subject. Where he needs an address, he reads `act.email` when it's present.